The model deprecations page that Anthropic publishes gives dates for four platforms, all of them Anthropic-operated: the Claude API, Claude Platform on AWS, Claude Models on Google Cloud (Anthropic managed), and Microsoft Foundry. A date normally covers all four. If one of them has a different date for a particular Claude model, the page states that date and names the platform beside it.